Given a list of user IDs and a team name, how does Python code turn them into a Claude Enterprise group? It takes two steps, because a newly created group has no members. Everyone on the list must already belong to one of the enterprise's organizations, otherwise that person's add fails with 404. With a `write:rbac_groups` Enterprise Admin API key, the Anthropic Python SDK creates the group and loops over `members.add`:

```python
client = anthropic.Anthropic()
user_ids = ["user_01AbCdEfGhIjKlMnOpQrSt"]

group = client.beta.organization.rbac_groups.create(name="Engineering")
for user_id in user_ids:
    client.beta.organization.rbac_groups.members.add(group.id, user_id=user_id)
```